"Building multi-agent systems: When and how to use them" is an Anthropic article published on January 23, 2026, and it was the first in a series of posts on multi-agent systems. It covers how to recognize the limits of a single agent, the three scenarios in which multiple agents excel, and common implementation mistakes. Cara Phillips wrote it, with contributions from Paul Chen, Andy Schumeister, Brad Abrams and Theo Chu.